**Can I filter Claude usage by workspace name?**

*We call ours "staging" and "prod". I was going to put those words in the query.*

The filter takes workspace IDs, the values that begin with `wrkspc_`. Retrieve them with the List Workspaces endpoint, or look them up in the Claude Console. Each ID then goes to `/v1/organizations/usage_report/messages` in a separate `workspace_ids[]` parameter:

```text
workspace_ids[]=wrkspc_01JwQvzr7rXLA5AGx3HKfFUJ&workspace_ids[]=wrkspc_01XYZ789ABC123DEF456MNO
```

Even when you report on specific workspaces, the call needs Admin API credentials: keys scoped to a single workspace, including workspace keys, don't work. The endpoint is part of the legacy Usage and Cost API, supported for Claude Console organizations. For anything new, use the Usage and Cost Analytics API, which is in beta.